**How OAuth scope width affects remote sessions on Google Cloud**

Widening **Google OAuth scopes** beyond the default changes where in-app Google sign-in works: it then requires a Linux or macOS host and a sign-in there, like gcloud sign-in and a credentials file, and a Windows host refuses it. With the setting empty or within the default, it works on a remote host, as does a credential helper. A credentials file outside the user's home directory on the device is refused. Versions older than Claude Desktop 20.12914.0 refuse in-app Google sign-in and support no Google sign-in on the host. These rules apply to Claude Models on Google Cloud (Anthropic managed) in SSH remote sessions of Claude Desktop on third-party (3P).